Asking support to look into one Claude API call works best when the call is named unambiguously. The Claude API supplies such a name in its response headers: a globally unique identifier for the request, for example `req_018EeWyXxfu5pfWkrYcMdjWG`. Read it from the response to the call in question and include it in the support message. The header that carries this value is `request-id`.